Once a stream connection to a Claude Managed Agents (beta) session closes, the incremental text that it failed to receive cannot be fetched again. A new connection gets no replay, and no request exists for asking the server to resend the missed fragments. The same is true whether the client was reading the session-level stream or the stream of one session thread. This is the no-replay limitation of event deltas, which reach only the open connection that asked for them through `event_deltas[]`.